**Picking a value that identifies a request's progress in MCP**

A string such as `"abc123"` is acceptable, and so is an integer, but the value MUST be one of those two types. The client may generate it however it likes, provided that no two active requests use the same one, because uniqueness across all active requests is a MUST. These constraints in the Model Context Protocol (MCP), version 2026-07-28, describe the progress token, which a client sends as `progressToken` when it wants progress updates for a request.

```json
"_meta": { "progressToken": "abc123" }
```